**Decision guide: writing Section 9.4.6 with or without interim analyses**

Anthropic's clinical-trial-protocol skill (anthropics/healthcare repository) offers two versions of protocol Section 9.4.6 in its Step 4 reference. The choice depends on whether the trial plans interim analyses, which are looks at the accumulating data before the study ends.

**If interim analyses are planned**

The protocol states three things first:
- The purpose is efficacy, futility or safety monitoring.
- The timing is given as a percentage of enrollment, a number of months or a number of events.
- The number of looks is one, two or more.

The DSMB (data and safety monitoring board) conducts the analyses. Investigators and the sponsor remain blinded, and the board recommends that the trial continue, be modified or be terminated.

Each purpose has its own method:

| Purpose | Method in the skill |
|---|---|
| Efficacy | Group sequential design with O'Brien-Fleming or Lan-DeMets alpha spending; overall alpha held at 0.05 |
| Futility | Conditional power; stop if it falls below a chosen threshold (20% is the example) |
| Safety | DSMB review of unblinded data; no formal boundary |

**If no interim analyses are planned**

The protocol says that there are no formal efficacy or futility analyses and that the study runs to full enrollment unless safety concerns arise. Safety oversight continues anyway. Investigators monitor safety continuously, and a DSMB or SMC (safety monitoring committee) working under a charter reviews aggregate data at a frequency the protocol names. The DSMB may recommend termination.

**Before relying on either version**

The skill produces preliminary protocols. Its README says they do not substitute for professional biostatistician review, FDA Pre-Submission meetings or legal review.